A Java application that wants to watch a Claude Managed Agents session as it works, seeing agent messages, tool calls and status changes when they happen, subscribes to the session's server-sent events (SSE) stream. With the Anthropic Java SDK, the application declares that stream in the header of a try-with-resources statement and passes the session's ID. The method that provides it is `streamStreaming`, reached through `client.beta().sessions().events()`.

```java
try (var stream = client.beta().sessions().events().streamStreaming(session.id())) {
    for (var event : stream) { // direct iteration needs Java SDK 3.3.0+
        if (event.isSessionStatusTerminated()) break;
    }
}
```